# Code review: an API key in a repository's Claude Code settings

A pull request adds this `.claude/settings.json` to a repository. The developers belong to a Claude for Enterprise organization whose Claude Code policy comes from server-managed settings, the configuration Owners set in the claude.ai console.

```json
{
  "env": {
    "ANTHROPIC_API_KEY": "<key from the company's Claude Console organization>"
  }
}
```

**Reviewer:** Requesting changes. A Claude Code session opened in this repository can stop applying the server-managed settings it had. A session receives the settings of whichever organization owns its credential, and a Claude Console key belongs to the Console organization where it was created. That organization is separate from our claude.ai Enterprise organization. Settings aren't delivered to accounts outside the managed organization, and a session on a Console API key counts as outside.

**Author:** Would routing to Amazon Bedrock with `CLAUDE_CODE_USE_BEDROCK` avoid the problem?

**Reviewer:** No. Configuring a third-party model provider bypasses server-managed settings. That covers `CLAUDE_CODE_USE_BEDROCK`, `CLAUDE_CODE_USE_MANTLE`, `CLAUDE_CODE_USE_VERTEX`, `CLAUDE_CODE_USE_FOUNDRY`, `CLAUDE_CODE_USE_ANTHROPIC_AWS` and any non-default `ANTHROPIC_BASE_URL`.

**Author:** Can administrators stop this without reviewing every repository?

**Reviewer:** They can deploy `forceLoginOrgUUID` or `forceLoginMethod` through device management. Claude Code then refuses, at start, sessions that use `ANTHROPIC_API_KEY`. Please remove the `env` entry before merging.